Warehouse supervisors at a garden supply wholesaler want a page that answers two questions: is Claude Enterprise access limited to certain network addresses, and which ones? The developer has been copying ranges out of an old network diagram.

The Compliance API's effective organization settings endpoint, `GET /v1/compliance/organizations/{org_uuid}/settings`, describes the IP allowlist in two rows. The ranges are in `ip_allowlist_ip_ranges`, a `string_list`:

```json
{
  "name": "ip_allowlist_ip_ranges",
  "type": "string_list",
  "value": ["10.0.0.0/8", "203.0.113.0/24"]
}
```

The second row, `ip_allowlist_enabled`, reports enforcement. It is `true` only while the allowlist is on and at least one range is active, so an allowlist that is switched on with no active range doesn't report `true`. The page should answer the first question from `ip_allowlist_enabled` and the second from the ranges row. A missing row means administrators can't control that setting.